When a Claude Skill seems not to have kicked in, the cause to check is a mismatch between the task the user described and the skill's name or description. Adjusting one of them is one fix, and mentioning the skill by name is another. After either change, the user tries again. Success is visible in Claude's thinking, where a loaded skill appears as "Reading [skill's name]".